The `auto_pager()` method extends a list call in the Anthropic Rust SDK (beta) from one page to the full set of items. List methods, `client.models().list(ModelListParams::new())` among them, return a single page at a time. With `auto_pager()` chained on, a `try_next()` loop receives items one by one while the SDK fetches further pages as they are needed:

```rust
let mut models = client.models().list(ModelListParams::new()).auto_pager();
while let Some(model) = models.try_next().await? {
    println!("{}", model.id);
}
```